**Advisor model: whose system prompt applies**

The advisor model, which the executor model consults through Claude's advisor tool (beta), runs under its own system prompt, supplied by Anthropic. Your system prompt still reaches it, but as part of the executor's transcript, which it reads as quoted context. During the call the advisor has no tools and no context management. It reads the transcript and returns strategic guidance.